**Q: iPhone app, want to call Claude directly from the device. Which authentication method?**

App Attest. It is the Claude API authentication method that lets an iOS or macOS app call Claude straight from the device. You have to register your app to use it, and the "App Attest for iOS and macOS apps" guide explains registration and how the method works.

The app gets a short-lived access token for one workspace in your Claude Console organization, so you have no key to create, copy, or rotate. Check the reach against what your app needs: App Attest covers Messages and token counting in that one workspace.